`batch.ts` is the runner for larger corpora in clinical-note-extract, a skill of Anthropic's experimental Claude for Healthcare plugin. It reads files in trusted code that is not model-steered and spawns one tool-disabled process per note. This gives it the same security posture as the skill's no-tools worker, without the ceiling set by the orchestrator's context. Validation costs one connector call per distinct code, not one per occurrence.